**Response stopped with `tool_use` and I see no usable token. Time for the no-token recovery routine?**

No. A `tool_use` stop has its own handling steps in Resumable Messages (beta on the Claude API), and so does an `end_turn` stop. Follow the steps for that stop reason.

The recovery options are for a narrower situation, where two things are true together: the turn is unfinished, and you hold no resumption token that you can use. In that case you pick one of three routes. You can retry an earlier resuming request with its token until that token expires, accepting that server tools can run again. You can start again without a token or the turn's blocks. Or you can prepare the turn and ask Claude to continue with a `user` message.